**Starting work before the VPN is up**

Each morning Hannah, a data analyst, opens her terminal before her company VPN has connected. Today she wanted to follow a long cleanup job from her phone and saw "Couldn't verify your organization's policy for remote control".

The message comes from Claude Code v2.1.281 and later, and concerns Remote Control, which lets claude.ai/code or the Claude mobile app continue a session running on her laptop. Claude Code couldn't fetch her organization's policy and had no saved copy on the machine to fall back on. It therefore keeps Remote Control off until it can confirm that the organization allows it.

The usual triggers are starting Claude Code offline, starting it before a VPN connects, or a proxy that interferes with the request. On a slow connection, the message can also show up while the first request is still in flight. Hannah's first step is to get the network connected.